Whether the economy is helping or hurting a company's sector is one question answered in the LSEG Financial Analytics Plugin's equity research snapshot. The `/research-equity` command describes the economic environment as a tailwind or a headwind, basing that summary on GDP, the consumer price index (CPI) and the policy rate in the market that is primary for the company. Those three indicators are retrieved in the workflow's sixth step through the LSEG tool `qa_macroeconomic`.